To get the tunnel token into the secret store of an MCP tunnel stack, open the tunnel in the Claude Console, reveal the value, and use the copy icon. The action leaves a record: your organization's Compliance API activity log captures every time the token is revealed or rotated. On the detail page, the control that reveals it is the eye icon labeled **Show token**. These steps apply to MCP tunnels on Claude Platform, which are available in research preview.